**Decision guide: picking a skill in Translate Listings for Etsy**

The Translate Listings for Etsy plugin, offered in the Claude marketplace, divides its work among skills, each a task with a stated occasion for use. This guide matches four seller situations to four of those skills.

**The seller has not decided on a language.** The choose-languages skill fits here. It shows which languages the Etsy shop has turned on and helps choose which to translate into first. Questions about Etsy languages, about selling abroad, or about where to start with translations are its intended occasions.

**A translation already exists.** When a seller pastes a translation of an Etsy listing or asks whether it is good, review-translation applies. It checks the text for four kinds of problem: lost facts, tags over 20 characters, wrong words and unnatural phrases.

**A buyer has written in another language.** A message, a question, personalization text or a complaint in another language is a case for translate-buyer-messages. This skill translates the buyer's message or order note and writes a reply in the buyer's language.

**Several listings need the same language.** For a shop section or a list of listings, translate-many-listings is the match. It translates several Etsy listings into one language, keeps the same words throughout, and sends each listing after approval.